**Which events actually make risk detection send mail about flagged sessions? I clicked Run check on our self-hosted Managed Agents console, saw a high-risk session, and my inbox stayed empty.**

There is one trigger: a daily check that finds new high-risk sessions. All parts of that condition count. The check must be the daily one, the sessions must be new findings, and they must be high risk. An empty inbox after clicking **Run check** is therefore consistent with how the feature works.

One permanent exception also applies on a self-hosted Claude Managed Agents server. If a daily check found sessions at a time when the server had no `mail` settings, risk detection never emails about those sessions, even once mail is configured.